Mutiny's monthly recurring revenue (MRR) grew 120% week over week after the company's launch, according to Anthropic's case study on the startup. The case study attributes this business traction to product quality. Mutiny generates branded sales assets with Claude, and CTO Nikhil Mathew credited the model with these words: "Opus is what allowed us to connect all of those dots."